**invoice-chase: voided Airwallex invoices**

The invoice-chase skill in Anthropic's small-business plugin warns that a voided Airwallex invoice keeps `payment_status: UNPAID`. A list filtered on payment status alone will therefore include invoices that nobody owes. The skill says always to pass a second filter as well:

```
status: FINALIZED
```

As an alternative, Claude can drop any row whose `status` is `VOIDED`.